**Getting a workshop agent to use its tools**

When an agent in anthropics/agent-sdk-workshop (Python, Claude Agent SDK) answers without touching its tools, first ask something that requires looking things up. Then check whether an edited system prompt lost the push toward tools that the starter prompts carry. Direct requests are worth trying too, such as "Delegate the research to the researcher sub-agent" or "Use your research tools to find...". These steps matter because tool use is a decision made by the agent's model, even with tools enabled.